**We've been using AI informally for a while and need some written ground rules. Does Claude Academy's small business course produce anything we could actually use?**

It does. In "AI Fluency for small businesses" you draft a short, honest AI use policy that fits your business and your team. The policy addresses transparency, accountability, and concerns about AI dependency. You also apply the full 4D Framework (the course's four competencies of Delegation, Description, Discernment, and Diligence) to a real task taken from your own business operations.